Naming a tool in a Claude Code subagent's `tools` field doesn't guarantee that the subagent gets it. A filter strips certain tools from all non-fork subagents, in the foreground and the background alike. One is `EndConversation`, a tool able to end the main conversation only. The others removed unconditionally are `Workflow`, `WaitForMcpServers`, `ScheduleWakeup`, `propose_skills`, `EnterPlanMode`, `CodeHost`, and `AskUserQuestion`.